Ingrid adapted a review agent and noticed that cases closed last week never turn up as examples for new ones. Only the seeded records do. Her handler had been copying the agent's verdict, "approve" or "reject", straight into each transaction's status.

The precedent search in the Claude Cookbook's MongoDB fraud review agent for Claude Managed Agents filters on `DECIDED_STATUSES`, the statuses that mark a case as decided, and the past-tense forms are the ones that match. For that reason the Python handler behind the `record_decision` custom tool translates the verdict after storing it:

```python
status = {"approve": "approved", "reject": "rejected"}.get(decision, decision)
db["transactions"].update_one({"transaction_id": transaction_id}, {"$set": {"status": status}})
```

With `approve` written as `approved` and `reject` as `rejected`, the transaction matches the filter and the vocabulary of the seed data, and it becomes eligible as precedent in later reviews.